Most of a Claude Tag Bundle credential can be edited piece by piece, because an update preserves whatever it doesn't mention; a new name, for example, goes in `display_name`. One property is permanent. A `basic` credential can't become a `bearer` one, so a different kind of authentication requires deleting the credential and adding another. The Claude Tag API, a beta open only to Claude Enterprise organizations, expects any `auth` in an update to hold the credential's existing `type`.